**A note to a new teammate: our riddle generator and its failure log**

Welcome aboard. The riddle tool sends prompts to `claude-opus-5-6` through the Message Batches API with the Anthropic C# SDK, and these are the conventions you will meet in it.

Every file that touches batches begins with `using Anthropic;`, `using Anthropic.Models.Messages;` and `using Anthropic.Models.Messages.Batches;`, next to `System`, `System.Linq` and `System.Threading.Tasks`. The client is created with `AnthropicClient client = new();`.

To add a riddle, append an entry to the `Requests` list of `BatchCreateParams`. That list is a C# collection expression holding target-typed `new() { ... }` entries, and the user turn is a `UserMessageParam`:

```csharp
new()
{
    CustomID = "riddle-moon",
    Params = new()
    {
        Model = "claude-opus-5-6",
        MaxTokens = 1024,
        Messages = [new UserMessageParam { Content = "Write a riddle about the moon." }],
    },
},
```

Pick the `CustomID` with care, because it is how we trace a result back to its request. `ResultsStreaming` can deliver results in any order, so we never rely on position and always read `item.CustomID`.

Once the batch has ended, the log is written like this:

```csharp
await foreach (var item in client.Messages.Batches.ResultsStreaming(batch.ID))
{
    if (item.Result.TryPickSucceeded(out var ok))
    {
        Console.WriteLine($"{item.CustomID}: done");
    }
    else if (item.Result.TryPickErrored(out var failed))
    {
        Console.WriteLine($"{item.CustomID}: {failed.Error.Error.Type.Raw()}");
    }
}
```

The error type really is nested under `.Error` twice, and `.Raw()` reads it. One gap remains for you to close: canceled and expired results fall through both branches, so those riddles are missing from the log until we also check `TryPickCanceled` and `TryPickExpired`.